**How the Messages API treats thinking blocks in a model switch**

A model switch to or from Claude Opus 5.6 requires no pruning of history on your side. Keep sending the full conversation. The API removes each thinking block, the block holding a model's reasoning, that the receiving model is unable to read, and those dropped blocks are not billed. Should the conversation come back to Claude Opus 5.6 later, the model can read the blocks it wrote earlier.